**The Claude Code supervisor**

The supervisor is a background service in Claude Code that runs background sessions, so they continue working after you close agent view (research preview) or your terminal. Each session runs as its own Claude Code process under the supervisor. Claude Code launches the supervisor the first time you background a session or open agent view with `claude agents`. The supervisor and the sessions it hosts authenticate with the same stored credentials that your interactive sessions use.